**Watching a routine run that was started over HTTP**

When an alert or CI job triggers a Claude Code routine through the API, the request returns as soon as the session exists and streams no session output. To follow the run, look over the changes, or keep the conversation going, someone opens the session's claude.ai page in a browser. Its address looks like `https://claude.ai/code/session_01HJKLMNOPQRSTUVWXYZ` and comes back in the `claude_code_session_url` field of the routine fire endpoint's response. A routine is a saved configuration on Claude Code on the web, and this endpoint for triggering one is experimental, so its response shape might change.